Building a second set of tools that mirrors an existing one means getting the secrets from somewhere other than the Claude Tag API. Even an Enterprise Admin API key with `read:claude_tag` gets no secret in any response, because none of the endpoints returns one. The protected values are the secrets of credentials stored in a Bundle, Claude Tag's named set of access for Slack channels and workspaces. The API is a beta offered to Claude Enterprise organizations only.